A product manager notices that three slide decks calculate retention three different ways, and nobody remembers which chart to trust. The domain template in the data-context-extractor skill of Anthropic's Data Analyst plugin offers two tables for this. Key Metrics gives each metric a row with its definition, source table, formula and notes or caveats. Related Dashboards, which is included only if applicable, lists each dashboard with its link and what to use it for. The headers are:

```markdown
| Metric | Definition | Table | Formula | Notes |

| Dashboard | Link | Use For |
```

The manager enters retention once in the first table, with the agreed formula and its caveats in the Notes column. In the second table he adds the dashboard's URL and a description of the questions it serves.